**Three ways to host Claude Managed Agents**

Claude Managed Agents runs Claude as an autonomous agent. A developer defines an agent, starts a session, and exchanges events with the agent while it works. Two parts of the system can be moved onto your own infrastructure. The sandboxes are the containers, VMs, or other isolated workspaces in which an agent's tools run commands and work on files. The service consists of the API, the agent loop, and the storage that holds agents, sessions, and session history.

Each hosting option is named for what you host:

| Option | Sandboxes | Service | Model |
| --- | --- | --- | --- |
| Cloud sandboxes (default) | Anthropic | Anthropic | Anthropic |
| Self-hosted sandboxes | You | Anthropic | Anthropic |
| Self-hosted Managed Agents | You | You | Anthropic, or a provider that you choose |

With cloud sandboxes, the default, Anthropic runs all three layers. Self-hosted sandboxes hand you the workspaces and leave the service and the model with Anthropic. Self-hosted Managed Agents extends this by giving you the service as well, and it is the only one of the three in which the model may run at a provider other than Anthropic.

For self-hosted Managed Agents, "your infrastructure" can mean a cloud account or an on-premise data center. Access is obtained by asking your Anthropic account team. Experience with the hosted service, meaning the service as Anthropic runs it, is not a prerequisite, so a team that is new to Managed Agents can begin with the self-hosted option.